**I'm writing alert rules for the Claude apps gateway. What audit event names can I match on, and which ones tell me who signed in?**

The gateway writes audit events to stderr as single-line JSON. The names include:

- Config and sessions: `config.load`, `session.mint`, `session.refresh`
- Device sign-in: `device.authorize`, `device.verify`, `device.callback`, `device.token`
- Auth and access: `auth.denied`, `access.denied`, `access.public_client`
- Serving: `inference`, `managed.serve`, `desktop_bootstrap.serve`, `desktop_bootstrap.denied`
- Spend and admin: `spend.blocked`, `admin.denied`, `admin.limit.upsert`, `admin.limit.delete`

Fields differ from event to event. For identity, use successful `session.mint` and `session.refresh` events, which carry `sub`, `email`, `client_ip`, and the result.